A matter folder in the commercial-legal plugin of Anthropic's claude-for-legal repository, located at `matters/<slug>/`, holds three files and one optional subfolder. `matter.md` records the client, counterparty, matter type, key facts and overrides. `history.md` is a dated log of events, decisions, drafts and reviews. `notes.md` holds free-form working notes. The optional `outputs/` subfolder is where skill outputs for that matter go.